# Deploy now or wait? Timing the Claude Desktop PKG for Macs

Administrators of a third-party (3P) Claude Desktop deployment sometimes need to install the macOS `.pkg` over an earlier install. Whether today is the right day depends on two version numbers: the one on the Mac and the one being served for download.

The served version comes from `https://claude.ai/api/desktop/darwin/universal/pkg/latest/redirect`. This link provides the newest version of the `.pkg` whose rollout has completed. To learn which version that is, send the link a `GET` request with redirect-following turned off and read the version number in the response's `Location` header.

| Served version is 7.37095.0 or later | Served version is at least as new as the Mac's app | Decision |
|---|---|---|
| No | No | Wait |
| No | Yes | Wait |
| Yes | No | Wait |
| Yes | Yes | Deploy |

The third row is the easy one to miss. Clearing 7.37095.0 doesn't help if the Mac already has a newer app, because macOS leaves a newer app unchanged. A served version equal to the installed one belongs in the last row, since the requirement is "at least as new".

This decision is the middle step of three. First comes reading the version from the `Location` header of the unfollowed `GET` request. Second comes waiting until both columns say yes. Third comes deploying the unmodified `.pkg`, with no repackaging, through your MDM (mobile device management) system at a time when Claude Desktop isn't running.